**Trading scan model for development speed on small pull requests**

Teams that want faster development on smaller pull requests have an option in CI security scanning: Anthropic says that Sonnet 5.5 or Opus 5.5 does well on such scans and may be worth the tradeoff. Its advice comes with a condition, which is to run one last scan on Fable ahead of the merge whenever that is possible. Fable is what the Claude Security plugin's GitHub Action uses when nothing is set, because its `model` input defaults to `fable`.